**A Slack workspace's `enabled` setting and removed channels**

The `enabled` setting of a Slack workspace in Claude Tag can undo a channel's off state: when it is `true`, removing the channel turns Claude back on there, so keep the channel if Claude must stay off. Read the value by calling List Slack Workspaces with `include_inherited` set to `true` (`includeInherited` in Java and PHP, `IncludeInherited` in C# and Go). For a channel shared across an Enterprise Grid, this check isn't sufficient. The Claude Tag API is beta and Claude Enterprise only.